Who was in the session? Olumide, an operations analyst, needs that answer for a weekly report on his team's Zoom co-browsing activity. He has the identifier of each session and needs the people attached to it.

For this the Zoom Cobrowse SDK API offers a GET operation summarized as "List session users", with the operation ID `Listsessionusers`. It appears under the Sessions tag in the Cobrowse SDK API reference of the partner-built Zoom plugin, in Anthropic's knowledge-work-plugins repository. Its path extends the session details path with `/users`, and the `{sessionId}` placeholder takes the identifier of the session in question:

```
GET https://api.zoom.us/v2/cobrowsesdk/sessions/{sessionId}/users
```

Because the path names one session, Olumide's report script makes this request once for each session it covers.